A consultancy installs the same museum audio-guide agent for five clients, and each client's server reaches Claude by a different route. When a model ships that is newer than the installed server release, the lead developer wants one checklist covering every site.

On self-hosted Claude Managed Agents, the checklist follows `inference.provider`, the setting that says where model calls go:

- `anthropic` (the Claude API) or `bedrock` (Amazon Bedrock): usually nothing, since the server finds the model in the provider's model list.
- `vertex` (Claude Models on Google Cloud (Google managed)) or `foundry` (Microsoft Foundry): add the model to `model_id_overrides`. Where the account uses the Claude API ID, map that ID to itself.
- `gateway` (a model gateway the client runs): add the model to `model_map`, as for every model.

Any site whose settings change must have its servers restarted.